One platform's support entry for Enterprise Frontier Safeguards (EFS) names no specific model at all and simply states "All models". EFS lets a company's eligible customers use Claude with their safety data kept in a bucket held by the company or by the customer. The entry applies to customer traffic sent through the Messages API, it is in beta, and it belongs to Claude Platform on AWS.